A client of Claude Managed Agents (beta, Claude API) has seven ways to act on a session. It can talk to the agent (`user.message`), pause it (`user.interrupt`), allow or deny a tool call (`user.tool_confirmation`), return a custom tool's output (`user.custom_tool_result`), or set an outcome to work toward (`user.define_outcome`). On `self_hosted` environments only, it can return an agent-toolset result (`user.tool_result`). On models that accept mid-conversation system messages, it can add a system message. Each of these travels as an entry in the `events` array of Send Events, `POST /v1/sessions/{session_id}/events`.